**Q: Any real numbers on what automatic context compaction costs in tokens for a multi-step agent?**

Yes. The Claude Cookbook tutorial "Automatic context compaction," published November 24, 2025, measured one run. It covers SDK-based compaction, where the `compaction_control` parameter in the Anthropic Python SDK (version 0.74.1 or later) replaces the conversation history with a summary once token usage passes a threshold.

In that run, a customer service agent processed five support tickets in 26 turns, and compaction fired 2 times. The agent used 82,171 input tokens and 4,275 output tokens, for 86,446 total tokens. The baseline run without compaction used 208,838 total tokens.

These figures describe that one workflow. If you use Opus 4.6, server-side compaction is recommended instead, since it needs no SDK-level configuration.